A chemistry department's IT coordinator, Devendra, used to keep a checklist for putting the Claude Science desktop app on lab machines running macOS, Windows, and Linux. New graduate students on the department's Team plan are now asking him which version to download.

The checklist is obsolete, because that desktop app has closed and the current Claude Science is not installed at all. Each person turns it on at claude.ai/science. On Team and Enterprise plans there is an earlier step: an Owner has to turn it on first in **Organization settings > Claude Science**, found at claude.ai/admin-settings/claude-science. If Devendra holds the Owner role, he can do that himself; if not, he asks whoever does. After that, he points the students to claude.ai/science to switch it on.